**Which code execution tool version do I need for programmatic tool calling? Any beta header?**

The minimum is `code_execution_20260120`, and there's no beta header to send. You adopt it on the Claude API by setting the tool's `type` to that version string:

```
type: "code_execution_20260120"
```

Versions of the code execution tool older than this one don't meet the requirement for programmatic tool calling. The same version also adds REPL state persistence, so it's the one to move to if you want state kept in the tool's REPL. It works on Claude Fable 5, Claude Mythos 5, Claude Opus 4.5 and newer, and Claude Sonnet 4.5 and newer.